**Run-to-run spread**

Run-to-run spread is the amount by which a Claude API eval's score moves when the same setup is run again. A difference between two variants that is smaller than this spread is not meaningful. One rep (a single trial) cannot reveal the spread, since it gives a point estimate without an error bar. For that reason the runner must be able to perform multiple reps, and each number in the report must carry an interval.